Managed Agents agent configurations are not limited to the Claude API. Three further platforms support these reusable, versioned definitions of a Claude agent: Amazon Bedrock, Claude Platform on AWS, and Claude Models on Google Cloud (Anthropic managed). The feature is in beta on each of them. One caution applies to Amazon Bedrock, where some of the agent configuration behavior works differently.